Subtitle jobs at a small film-localization studio come in two sizes: trailers that a Claude API agent finishes quickly, and full series that keep it working through a very long session. The producer wants to know whether having the conversation summarized partway through would lower costs for both.

The matching feature is compaction, the server-side edit that summarizes the conversation and continues from the summary. Its payoff depends on session length. In the runs measured for Anthropic's platform docs, compaction cut roughly a third of the bill on the long run and saved nothing on the short one.

So the series jobs are the candidates, and the trailers are not. Those figures are directional, and the studio should confirm them on its own jobs, counting the summarization call, which is billed like any other request.